A developer at a training company holds a JWT for Zoom and wants his Windows app to sign in without hanging forever. The function `AuthenticateWithMessageLoop` in the Zoom plugin's Windows Meeting SDK example does this. It places the token in the auth context and starts authentication, giving up at once if the call is refused:

```cpp
AuthContext context;
context.jwt_token = jwt;

if (authService->SDKAuth(context) != SDKERR_SUCCESS) {
    return false;
}
```

The result comes later by callback, so the function loops while not yet authenticated and not exiting. Each pass pumps Windows messages with `PeekMessage`, `TranslateMessage` and `DispatchMessage`, measures elapsed time with `std::chrono::steady_clock`, prints "Authentication timeout" and returns false once 30 seconds have passed, and sleeps 100 milliseconds so the CPU does not spin.